# How to check an app before upgrading the Anthropic TypeScript SDK to 1.0.0

An application that moves from version 0.131.0 of the Anthropic TypeScript SDK to 1.0.0 passes through several releases that touch existing code. Four checks cover them.

**1. Account for the API version.** Version 1.0.0 (2026-10-21) added support for the new API version 2026-10-21 and marked that change as breaking. The same release gave list spend limits a `workspace_id` filter and the `usage_tier` scope type.

**2. Decide about tracing.** Native OpenTelemetry tracing arrived in 0.134.0 (2026-10-14). If your app registers a global tracer provider, the SDK creates spans with it after the upgrade, and they are exported with the rest of your traces. Requests also get trace context headers from the global propagator. To opt out, pass `openTelemetry: false` to the client or set the environment variable:

```sh
export ANTHROPIC_OPEN_TELEMETRY=false
```

**3. Review stream handlers.** Version 0.136.0 (2026-10-20) made the client yield server-sent events with unrecognized event names, so check what your handler does with a name it does not know. That release also made the tool helpers accept every tool definition field, added workspace rate-limit updates to the Admin API, and put `data_refreshed_at` and `has_more` on analytics report pages.

**4. Replace the deprecated role field.** RBAC (role-based access control) roles gained `display_name` in 0.132.0 (2026-10-07), which also deprecated `name`. Search for reads of a role's `name` and switch them. While you are in admin code, note that list workspaces received `include_default` in that same release. Its `ids` filter came later, in 1.5.0 (2026-11-04), so 1.0.0 does not include it.